**I know how to point the Anthropic Python client at our test server. Where does the proxy address go? Do I need a second client object?**

One `Anthropic` client takes both settings. The server address goes in `base_url`, and the proxy address goes on a `DefaultHttpxClient`, the SDK's own HTTP client class, which you pass as `http_client`:

```python
from anthropic import Anthropic, DefaultHttpxClient

client = Anthropic(
    base_url="http://my.test.server.example.com:8083",
    http_client=DefaultHttpxClient(proxy="http://my.test.proxy.example.com"),
)
```

Both names are imported from the `anthropic` package. Replace the two example URLs with your own server and proxy. Stay with `DefaultHttpxClient` here, because it preserves the SDK's default timeouts and connection limits. Avoid a raw `httpx2.Client`, and never use a client from the `httpx` package. Async code has a counterpart named `DefaultAsyncHttpxClient`.